A discovery director sees a tidy set of results from her team's trial run on the practice protein and asks whether the same can be expected on the company's own targets. The trial used Binder Gauntlet, Anthropic's Claude Code skill for designing de novo miniprotein binders, on its public sample target, the IgV domain of human PD-L1.

The Binder Gauntlet guide describes PD-L1 as a well-studied, rigid, single-domain target with a known functional face. According to the guide, those properties make it two things at once: a fair test of a team's setup and an easy case for the method. It then warns, "Your own targets will probably be harder."

So the director should read the trial as a test of the team's setup on an easy case, and plan for the portfolio targets to be more difficult.